**Q: Once we put our sister company on the trusted organizations list, is our `limited` sandbox migration finished?**

Only part of it is. In Claude Managed Agents (beta), trusting an organization is meant for sandbox code that has to use that organization's credentials. Its access tokens and API keys then work in your sandboxes the way credentials from the session's organization (the one running the session) do. Two kinds of calls must still move out: calls that fail with a key from any organization, and calls that trigger a Claude Code routine in another organization, trusted or not.

Weigh the risk first. Malicious code in a sandbox can send your data to a trusted organization, so add your sister company only if you trust it with everything in your sandboxes.